A customized `/pattern-audit` skill, saved from a pattern consistency audit in Claude Cowork, carries the team's component inventory, ownership map and performance lookups. Sharing it with teammates means each designer can call the same check for existing patterns with one line before crit, the design critique. With that check in place, the design system stops growing five ways to do one thing.